Answering one waiting tool call in Claude Managed Agents leaves any other waiting calls unanswered. The client responds once per tool-use event marked `evaluated_permission === 'ask'`, naming each by its `event.id`. Custom tools add a second duty: after an `agent.custom_tool_use` call is allowed, running the tool remains the client's job. Each answer is a separate `user.tool_confirmation` event, sent in the TypeScript SDK through `client.beta.sessions.events.send()`:

```ts
await client.beta.sessions.events.send(session.id, {
  events: [{ type: 'user.tool_confirmation', tool_use_id: event.id, result: 'allow' }],
})
```